**Q: Reviewing a pull request that sends `"adaptive"` as the value of `output_config.effort` to the Claude Messages API. Approve it?**

Send it back for a fix. `adaptive` names a thinking mode, the one in which Claude determines when and how much to think. It isn't an effort level and shouldn't be passed as an `effort` value. The effort parameter takes a level such as `low`, `medium` or `high`. A valid setting in the Python SDK looks like this:

```python
output_config={"effort": "medium"}
```

If the author wanted Claude to adjust its reasoning to each problem, that behavior belongs to adaptive thinking, which is a thinking setting. In that mode, the effort level you choose influences how often and how deeply Claude thinks.